**Draft-only mode in outreach-composer**

Outreach-composer, which belongs to Anthropic's small-business plugin, runs draft-only when no mail connector is available. In that mode Claude produces the outreach copy formatted to paste anywhere instead of queuing sends. The skill describes this as "a complete outcome, not a degraded one," noting that plenty of owners prefer to send from their own email client anyway.